# Platform by platform: three Claude Fable 5.2 features that vary with where you call the model

A client that reaches Claude Fable 5.2 through more than one platform can't assume one configuration fits all. Three features differ: fast mode in Messages API requests, the `inline-tools-2026-09-15` beta header, and the earlier `computer_20251124` computer use tool. The header enables mid-conversation tool changes (beta), which add or remove tools in a `role: "system"` message. That avoids editing `tools`, an edit that would fail the prefix check on earlier thinking blocks.

**Claude API.** Fast mode is available and the `inline-tools-2026-09-15` header applies.

**Claude Models on Google Cloud (Anthropic managed).** Like the Claude API, it has both fast mode and that header.

**Claude Models on Google Cloud (Google managed).** Fast mode is available. This platform isn't among the four named for `inline-tools-2026-09-15`.

**Microsoft Foundry.** The header applies. Fast mode is offered for deployments hosted on Anthropic, under the model ID `claude-fable-5-2-fast`.

**Claude Platform on AWS.** The header applies. It isn't one of the four fast mode platforms for Claude Fable 5.2.

**Amazon Bedrock.** Only here do Claude Fable 5.2 and Claude Mythos 5.2 accept `computer_20251124`. With the InvokeModel API, put `computer-use-2025-11-24` in the `anthropic_beta` array of the request body. On each of the other platforms, that tool returns a 400 error and computer use goes through the `computer_toolset_20260801` toolset.

A second header, `mid-conversation-tool-changes-2026-07-01`, handles tool changes that name a tool by reference. It has its own list of supported platforms, so verify yours before sending it.